**Worked example: a terminal session over SSH with Claude Code 2.1.269**

Suppose a developer connects to a remote machine over SSH from Alacritty 0.16, moves into a project directory and starts Claude Code, Anthropic's agentic coding tool:

```bash
claude
```

**Step 1: typing a prompt.** The developer presses Shift+Enter to add a line to the prompt, and it works. Version 2.1.269 improved keyboard support over SSH and in terminals that Claude Code does not recognize. The test is whether the terminal answers the kitty keyboard query. Those that do, such as foot and Alacritty 0.16+, get Shift+Enter and Ctrl+Shift shortcuts.

**Step 2: choosing an output style.** The same release added a command that lists and switches output styles, with an optional name:

```text
/output-style [name]
```

The developer uses it to see the styles and pick one. It would be equally available over Remote Control, in a cloud session or in another headless session.

**Step 3: checking an edit.** Claude runs a shell command that changes several files. Because the Bash tool is handling file edits in this session, the tool result includes a diff of the files that the command changed. The setting for this feature, also new in 2.1.269, is `bashEditDiffEnabled`.

**Step 4: trimming the display.** While Claude works, a tip beside the spinner suggests `/focus`. That tip arrived in 2.1.269. The developer runs the command and gets a view with just three things: their own prompt, a one-line summary of the work, and the response.